Deployments in Microsoft Foundry are the Claude model instances you call through the API, and you are not limited to one per model. You can create multiple deployments of the same Claude model, each under a different name. Doing so lets you manage separate configurations or rate limits. A request selects a deployment by passing that deployment's name in the `model` parameter.